Three hundred tool calls into a database migration, an agent's history is mostly finished steps. Its developer wants the old turns condensed, sets the `compaction` parameter, and gets a 400.

The agent runs on message threads, a Claude Messages API beta (header `message-threads-2026-08-12` on every request) that stores the conversation on the server. Threads don't support compaction, including compaction on demand. A request with `thread` returns a 400 if it sets `compaction`, or if it sends a `compaction` block with the `compact-2026-09-04` beta header. A thread is append-only, so its earlier turns can't be replaced with a summary.

To shrink the conversation, write the summary in your own code and start a new thread from it. Send the summary as an ordinary message, include `system` and `tools` again, and add:

```json
"thread": {"type": "create"}
```